Model Context Protocol (MCP) connectors are the means by which Claude for Financial Services links Claude directly to leading financial data providers such as Daloopa and S&P Global. Through these connectors, a user queries provider data in natural language and receives responses that carry source citations. Access requires Claude for Financial Services together with valid licenses for the chosen data providers.